`event_delta` carries one new fragment of text in a Claude Managed Agents live preview of an `agent.message`. Its `event_id` names the message being previewed. The `delta` object has `type: "content_delta"`, an `index`, and a `content` object of type `text` whose `text` field holds the fragment:

```json
{"type": "event_delta", "event_id": "sevt_01abc...", "delta": {"type": "content_delta", "index": 0, "content": {"type": "text", "text": "Here is the summary"}}}
```

Messages API streaming uses `content_block_delta` as its delta type, so accumulator code built for that API does not carry over unchanged.